`priority` is a `service_tier` value whose rows show a token cost of zero in Anthropic's Usage and Cost Analytics API. A zero amount divided by a token count says nothing useful about a Claude model's rate. When computing per-token rates from `GET /v1/organizations/analytics/cost` and `GET /v1/organizations/analytics/usage`, group both reads by `service_tier` (along with `model`) so these rows are identifiable, then drop them and derive rates from the rows that remain.